**Which calls can't be marked as running**

Answering a call right away and sending its outcome later, which is what async tools do on the Claude Messages API, isn't possible for every kind of call in a request. Three features may share the request under certain limits while their calls stay non-async: server tools, the MCP connector, and programmatic tool calling. A separate request field also combines with async tools only under limits of its own, and that field is `thread`.